**`user.message` events for GitHub changes**

A `user.message` event sends a natural-language instruction to a Claude Managed Agents (beta) session. When the agent has the GitHub MCP server and a mounted repository, the message can ask it to make a code change and push it. In the Python SDK, `client.beta.sessions.events.send` takes the session ID and an `events` list, with the instruction in a `text` content block.

```python
client.beta.sessions.events.send(
    session.id,
    events=[
        {
            "type": "user.message",
            "content": [
                {
                    "type": "text",
                    "text": "Fix the type error in src/utils.ts, commit it to a new branch, and push it.",
                },
            ],
        },
    ],
)
```